Many AI regimes give one set of obligations to the builder, which develops or provides an AI system, and another to the deployer, which puts it to use. A company's role therefore has to be researched regime by regime, using each one's own definitions. That check is part of asking whether a regulation applies, which sits beside when it takes effect and what is actually new. The three questions form Step 1, the scoping step, of the reg-gap-analysis skill in the ai-governance-legal plugin of Anthropic's anthropics/claude-for-legal repository.